After a product launch, a cosmetics brand's script removes leftover campaign files and projects through Anthropic's Compliance API. Reads run smoothly at the same pace, but removals hit 429 in bursts.

The projects belong to the new projects experience, where two calls count against a delete budget for the parent organization on top of the shared limit of 600 requests per minute:

```text
DELETE /v1/compliance/apps/projects/{project_id}
DELETE /v1/compliance/apps/chats/files/{claude_file_id}
```

The first applies to a project in that experience, and the second to one of its files. Staying under the shared limit therefore doesn't rule out a 429. When the delete budget refuses a call, the response carries a `retry-after` header of `1`. That value is only a minimum wait, so the script should honor it and then back off exponentially if the 429 comes again.